**Which header goes with per-message effort on the Claude API**

To change effort for later turns of a conversation while keeping the prompt cache, a Claude API developer puts a system message containing `output_config.effort` into `messages`. Anthropic calls this beta per-message effort and announced it on September 1, 2026, together with two other betas for long conversations. Each of the three has a separate header, and the one belonging to per-message effort is:

```
mid-conversation-output-config-2026-07-01
```